A consultant is cleaning up a client's embedded Zoom Contact Center integration. The code has branches for an older embed behavior, and he is tempted to delete them and target only the newest version shown in the documentation.

The partner-built Zoom plugin in Anthropic's knowledge-work-plugins repository addresses this case in its Contact Center versioning reference. Smart Embed v3 is the forward path in the docs, it says. It adds a condition, though: if an account still has older embed behavior, the integration should maintain version-gated code, meaning code that takes a different path depending on the version in use.

The consultant therefore needs to check how the client's account actually behaves first. New work can aim at Smart Embed v3, but if the account still shows older behavior, the gated branches stay.